**Superpass is an Anthropic-made plugin, right? It says Verified.**

No. The Superpass plugin in the Claude marketplace lists its maker as "system operator". The Verified label is its developer tier, and it refers to the developer's identity. The marketplace explains the tier this way: "Verified plugins come from developers whose identity Anthropic has verified." Anthropic's role, as that label describes it, is verifying who the developer is. For Superpass, the plugin that tells you where the chip is in a passport or ID card and how to read it with an iPhone, the developer is "system operator" and its tier is Verified.